**My voice assistant from the ElevenLabs cookbook dies with "ImportError: PortAudio library not found". Is that a bug in the script?**

The ElevenLabs <> Claude cookbook, found at `third_party/ElevenLabs` in the anthropics/claude-cookbooks repository, treats it as a dependency issue. It groups `ImportError: PortAudio library not found` together with audio playback failures, and the remedy for both has two parts. First, install the system-level dependencies PortAudio and FFmpeg for your operating system. Second, reinstall the Python dependencies:

```bash
pip install -r requirements.txt
```

The order in the cookbook's troubleshooting guide is system packages first, then the Python reinstall.